Reasoning is on by default for Claude Haiku 5.5 in the Messages API: omit the setting, and the request still gets adaptive thinking. Response handling should therefore locate the answer by checking each content block's `type`, not by taking whichever block comes first. Code that set a token budget on Claude Haiku 4.5 has an edit to make too, because this value returns a 400 error on Claude Haiku 5.5:

```json
{ "type": "enabled", "budget_tokens": 8000 }
```

The replacement value for the `thinking` field is `{"type": "adaptive"}`.